Holding Claude Desktop users on the current commit of a `github` or `git` plugin marketplace is done by turning off Sync automatically in Setup. The branch or tag is then saved in `syncRef` for later updates, and nothing but Setup reads that field. A plugin from a different repository is not held by this alone, since it needs a `sha` to remain on a version. The switch was added to the `allowedPluginMarketplaces` setting in Claude Desktop v20.24353.0 (2027-01-05).